**`created_by.iam_user_actor` in `anthropic_beta_bedrock_memory_store`**

`created_by.iam_user_actor` is nested under `created_by`, the attribute for the caller that created a memory store (a named container for agent memories on Amazon Bedrock), in the `anthropic_beta_bedrock_memory_store` data source of the public beta Anthropic Terraform provider. It has two read-only fields. `arn` is the IAM user's ARN at the time of the request, and `iam_user_id` is the IAM user's unique ID. Renaming the user changes its ARN and not its ID.

```
created_by.iam_user_actor
  arn         (String)
  iam_user_id (String)
```